**Q: Checking my understanding: the cost figure in a Managed Agents usage snapshot is a running total at public prices, not the cost of the latest turn?**

That's correct. In the beta Claude Managed Agents API, `BetaManagedAgentsSessionUsageSnapshot` has an optional `list_cost` field of type `BetaMonetaryAmount`. It is the cumulative list cost of the session across all turns, priced at public list rates.

The optional `server_tool_use` field, of type `BetaManagedAgentsServerToolUsage`, accumulates the same way: it reports cumulative usage of server-executed tools across all turns. Neither field is limited to the most recent turn.